When a customer-managed key (CMEK) is revoked or disabled, traffic on Claude Platform doesn't always halt immediately. A CMEK is the key in your own key management service that encrypts a workspace's data. Provided it has taken effect on the workspace, requests can succeed for up to an hour more, and then requests to the workspace fail. Taking effect can itself need up to a day on a workspace that was already serving traffic when the key was attached.